**Q: Folder layout for a skill?**

A: The skill-creator skill in Anthropic's financial-services repository says every skill consists of a required SKILL.md file and optional bundled resources:

```
skill-name/
├── SKILL.md (required)
└── Bundled Resources (optional)
    ├── scripts/
    ├── references/
    └── assets/
```

Each optional folder has its own purpose. `scripts/` holds executable code (Python, Bash, etc.). `references/` holds documentation intended to be loaded into context as needed. `assets/` holds files used in output, such as templates, icons and fonts. SKILL.md is the only required file, so a skill can exist without any of the three folders.